A carpenter just wants to see what a cordless drill costs at a few stores and has no interest in signing up for another service yet. With the Shopping by Supraise plugin in Claude, he doesn't have to, because searching works without an account. He can ask for drills and see product cards with photos, seller prices and ratings in the chat. An account becomes necessary once he goes further. Carts, checkouts, orders and gift plans all need a Supraise account. If he finds a drill and wants to put it in a cart or check out, that is the point where he needs to have one.